The server certificate and the certificate authority (CA) of a Claude Enterprise MCP tunnel form a pair: the CA signs the certificate, and the certificate identifies your proxy to Anthropic. When the setup component created them, the server certificate lasts 90 days and the CA 5 years. On Helm, the chart schedules the certificate's renewal, whereas on Docker Compose scheduling it is your job. Replacing the CA requires a new setup token, which an Owner creates.